**Q: Which number does Anthropic's On-Call Kit treat as its north star, and why that one?**

The "bad change escaped" counter. The kit's `eval/replay.md` leaves the exact definition to each team, describing it as whatever your equivalent is of "PRs reverted because a bad merge got through". It should be trended on a dashboard that humans already look at. The file calls it the north-star number because it measures whether faster triage is actually protecting the system. It is one of three operational metrics tracked weekly in the kit, along with on-call health and the rubber-stamp fraction.